Tests for Rust code that talks to the Claude API can draw on helpers shipped inside Anthropic's public beta `anthropic` crate. There is a mock module under the transport layer, `transport::mock`, along with `Message::mock` and the webhook method `beta().webhooks().sign`. A default build does not include these helpers. They appear once the project enables the Cargo feature named `test-util`.

```sh
cargo add anthropic --features test-util
```